After a device moves to an admin console organization, Claude Desktop SSH sessions can start again on hosts where the sandbox isn't available, even though the device's profile says to refuse them. The move means that the `refuse` value of `sshHostSandboxUnavailable` stops applying when it comes from the device's profile or from the bootstrap server for that profile. Administrators who rely on refusal should check their devices for this case.